Cross-session messaging in Claude Code, which carries messages between your sessions, requires v2.1.224 or later on macOS and Linux, including Linux inside WSL 2. Native Windows needs v2.1.234 or later. With API key authentication, messaging works only between sessions on the same machine. On Amazon Bedrock, Claude Platform on AWS, Google Cloud (Anthropic managed), Google Cloud (Google managed), and Microsoft Foundry it is likewise same-machine only, and the minimum version rises to v2.1.248.